A lab manager is preparing an onboarding session for new graduate students and wants to tell them what will happen the first time they get set up with their life-sciences assistant.

The `start` skill of the bio-research plugin (in Anthropic's anthropics/knowledge-work-plugins repository) gives Claude a fixed sequence. It tells Claude to orient a biological researcher through five steps, in order:

1. Display a welcome message.
2. Check which MCP servers, the plugin's data sources and tools, are connected.
3. List the analysis skills available in the plugin.
4. Mention the optional binary MCP servers that are installed separately.
5. Ask how it can help.

The manager can tell students that the question about their own work comes last, after they have seen what is connected, which skills exist and which extras they could add.